**Finding which check blocked a retry's credit**

A retry of a refused Claude request can succeed on the fallback model and yet show the cache billed as a write. To learn why, inspect the usage data of the response. If the credit didn't apply, a `reason` identifies the failed check, and fixing that problem and resending within 5 minutes will often still redeem. The field to read is `usage.fallback_credit.status`, which holds `not_applied` in this case and belongs to the fallback credit beta (`fallback-credit-2026-07-01`).